**`disableAutoUpdates` in Claude Desktop on 3P**

`disableAutoUpdates` is the managed-configuration key that controls whether Claude Desktop on third-party (3P) checks Anthropic's update feed and downloads new builds. The default is `false`, so updates are on. At `true`, the app never checks for or downloads updates, and the IT team must redistribute new builds. Automatic plugin updates in local Code sessions stop as well, unless a user sets Claude Code's `FORCE_AUTOUPDATE_PLUGINS` variable. The key has no effect on `apt` updates on Linux, which are turned off on the device.